**`show_first_prompts` and `show_clock_lines`**

`show_first_prompts` and `show_clock_lines` are deterministic log readers in the Python Claude Cookbook notebook "Multi-agent teams under latency pressure and budgets" (September 18, 2026). The first prints the opening message that the lead and the first helper received, each with the clock line that followed. Under latency pressure, both messages end with the time-matters sentence. The second prints each agent's elapsed-time clock lines in order, or "No agent was shown a clock in this run." when none were logged. Both take the dict returned by `run_team`.

```python
show_first_prompts(result)
show_clock_lines(result)
```